**Does the endpoint type restrict pay-as-you-go use of Claude?**

Choosing among global, multi-region and regional endpoints does not affect whether pay-as-you-go traffic is accepted, since all three types on Claude Models on Google Cloud (Google managed) take it. The question that does need a lookup concerns provisioned throughput. To learn which endpoint types offer it for a specific model, open that model's page from Google Cloud's list titled Anthropic's Claude on Google Cloud models.